Claude Fable 5.1 and Claude Fable 5 are listed for effort, the setting that determines how many tokens Claude puts into a response, on every cloud platform and API except Microsoft Foundry (hosted on Azure). Claude Fable 5.2 has narrower coverage. It is absent from Microsoft Foundry (hosted on Azure) too, and it is also absent from the Messages API list on Amazon Bedrock, though Managed Agents on Amazon Bedrock lists it.